# Worked example: three interruptions in one Code Mode session

Priya uses Claude Code v2.1.327 with `--model claude-opus-5-5`, in auto mode, with no IDE connected. She has turned on Code Mode, the experimental feature in which Claude writes JavaScript that makes tool calls. Her settings include a `PreToolUse` hook and a `UserPromptSubmit` hook.

**Refusals with no prompt.** After auto mode's classifier blocks repeatedly, Priya approves a piece of code herself. That approval means she can be asked about tool calls in this code and in earlier code that hasn't finished. She leaves her desk, and a prompt appears reading "Claude Code will automatically block this request in 1:59, to avoid holding up an unattended session". Nobody answers, so the call is refused. The next calls that would have shown a countdown are refused too, without prompting. When she returns, she sends Claude a message, which restores the prompts.

**A refused call outside code.** Later, Claude reports another refusal, and Priya asks for the error text. It is `the hook did not finish`, one of two errors (the other is `the hook failed`) that say her `PreToolUse` hook gave no decision. This one points to a timeout, or to an agent hook that ended undecided. The refused call wasn't made from JavaScript, which is possible: once Claude has run code, the error can show up on calls outside code as well.

**Missing output.** Her test output never arrives, and the reply gives only the reason text from her own hook. She asks Claude to quote the message it received, and the quote contains `UserPromptSubmit operation blocked by hook`. Her `UserPromptSubmit` hook had taken the code's output as a prompt and blocked it, which can happen before v2.1.328.